Auto mode in Claude Code can lose both of its ways to check an action: the server's checks may not reach the session, and the API may no longer accept the fallback classifier requests that Claude Code sends itself. In that state, you approve most of the actions it would have checked, or they are denied. The VS Code panel and the Desktop Code tab ask as well from v2.1.337 onward, and a terminal shows `Auto mode can't check actions in this session, so this one needs your approval`.